`user.interrupt` in Claude Managed Agents (beta) responds differently depending on the state of the target thread, where a thread is one agent's event stream within a session. If the thread is idle with `end_turn` or `budget_reached`, the interrupt is a no-op and changes nothing. If the event names a thread that has terminated, the request fails with a 400 error.